**Calling a datasource's own API through Grafana**

When a caller wants a datasource's own API, Grafana can proxy the request. With Prometheus, the proxied paths include `api/v1/metadata`, `api/v1/label/__name__/values` and `api/v1/series`, each placed after `resources/`. Both `GET` and `POST` are accepted. According to the grafana-api skill reference in Anthropic's claude-tag-plugins repository, the endpoint that does the proxying is this one:

```
/api/datasources/uid/{uid}/resources/{path}
```